**Comparison: the three voices in "Building Agents with Claude Opus 4.8: Live Demos with Letta and Browserbase"**

This on-demand Anthropic webinar pairs two product builders with one Anthropic speaker. Its subject is how Letta and Browserbase run their agentic products, that is, products built around AI agents, on Claude Opus 4.8.

| Speaker | Organization | Role |
|---|---|---|
| Charles Packer | Letta | CEO and co-founder |
| Shrey Pandya | Browserbase | Growth engineer |
| Omeed Mariani | Anthropic | Applied AI |

Packer and Pandya represent the companies that build on the model, one as a founder and chief executive and the other as an engineer. Letta and Browserbase each supply a live demo of how Claude Opus 4.8 is integrated into the company's product, shown with real workflows and results. Mariani represents Anthropic, whose description also calls him a member of its technical staff.

Anthropic's description names several topics for the conversation. One is what makes Claude Opus 4.8 uniquely capable for the use cases of Letta and Browserbase. Others concern the teams' experience, namely the things that surprised them, the things that failed to work at first, and the design decisions that drew the most value from the model.

All three roles meet in the Q&A, which Anthropic bills as "Q&A with practitioners." It features two product builders and an Anthropic team member who, in the description's words, "work with Opus 4.8 every day."